Four internal items travel with a draft employment policy and come out before it goes into the handbook: which states were checked in the jurisdictional scan and which have variance, any conflicts with the existing handbook, any state where the law is currently shifting, and the review cadence, either annual or tied to a given event. They are called Drafting Notes and follow the Core Policy and State Supplements in the output template of `policy-drafting`, a skill in Anthropic's employment-legal plugin (anthropics/claude-for-legal).